The NVIDIA BioNeMo Agent Toolkit is a plugin that appears in the Claude plugin marketplace on claude.com. Its listing names NVIDIA BioNeMo as the maker and carries the label "Anthropic verified". The subject of the plugin is biomolecular research, which it addresses through a set of NVIDIA BioNeMo skills.